**Q: I'm moving a project from Claude Opus 4.7 to Opus 4.8. Does the training data window move forward with that switch?**

It stays where it is. Both Claude Opus 4.8 and Claude Opus 4.7 were trained on data up until January 2026, so they share one knowledge cutoff (the date where a model's training data ends). After the switch, the same caution applies: Claude Opus 4.8, like Opus 4.7, may be unaware of events after January 2026 and may not have accurate information about them. Among Opus models, later cutoffs come with Claude Opus 5, at May 2026, and Claude Opus 5.5, at June 2026.